A ticketing company names its buckets like domains, so an engineer proposes `Claude.Tickets.Store` for the Amazon S3 bucket that will hold Claude's safety data. A colleague suggests borrowing the name of an existing bucket.

The first idea breaks the rules for `bucket_name`, the field in `provider_config` sent when registering External Storage (Anthropic's record of the bucket) through the Admin API. The name has to be globally unique and between 3 and 63 characters long. Only lowercase letters, digits and hyphens are allowed, dots are excluded, and the first and last characters must be a letter or digit. `acme-claude-retention` has the right shape.

The second idea is ruled out when the setup file from the Claude Console creates the bucket: the name then can't be that of a bucket you already own. These rules apply to customer-owned storage in Enterprise Frontier Safeguards, which is in beta.